**Tunnel OAuth configuration in Claude Enterprise: what does it do, and what's the catch?**

It's one of two methods for making OAuth sign-in work for an MCP server reached through an MCP tunnel, the other being split metadata. Claude normally reads endpoint URLs from the authorization server's metadata and from the MCP server's `/.well-known/oauth-protected-resource`. With **Tunnel OAuth configuration**, a setting on the connector holds those URLs, and you don't edit either document.

The cost falls on your members. The method requires a new connector, which means everyone who is already connected has to connect again.